Bio Research, a plugin for Claude, gives researchers four kinds of lookup from one place. It can search biomedical literature through PubMed and preprint servers, access journal articles, explore drug target databases, and browse clinical trial registries. The plugin's marketplace listing stresses that all four of these activities are available "all from one plugin."